**A required field is absent and the tool still ran**

Picture a `write_file` tool that executes with a `path` but no `contents`, although both are required. With `eager_input_streaming` enabled, the Claude API sends input unbuffered and unvalidated, and some beta tool runner helpers do not stop it. Missing required fields get through Java annotated classes, Go struct tags and Ruby `BaseTool`, while TypeScript `betaTool()` and PHP `BetaRunnableTool` forward any parsed value. Two remedies exist: put a validation step inside `run`, or keep eager streaming disabled on that particular tool.